**Q: Claude Duet asked me to approve an email it wrote. Can I just tap approve? It's been right so far.**

Read it first. Claude Duet is a proactive agent in research preview, and it can get things wrong. It may misread an email thread, or it may misjudge how urgent something is. An approval request is the message in which Claude Duet shows you an important action that it's about to take, like sending an email or making a purchase, and waits for your go-ahead. Review each draft and each approval request before you confirm it. If you can't approve right away, Claude Duet finishes the rest of the task and brings the approval back to you later.